**The life of a dream in Claude Managed Agents**

A dream is a job in Claude Managed Agents that reads an existing memory store together with 1 to 100 past session transcripts and writes a new, reorganized memory store. Dreams are in research preview on the Claude API, and their endpoints require the `dreaming-2026-04-21` beta header.

The job is asynchronous. A typical run lasts from minutes to a few hours, and the number of input transcripts drives that duration. The caller follows progress by retrieving the dream by its ID at intervals and reading `status`, which takes one of five values:

- `pending`: the dream was created and is waiting in the queue.
- `running`: the pipeline is at work, and `usage` changes as it progresses.
- `completed`: the run succeeded, and `outputs` holds the new memory store.
- `failed`: an error ended the run.
- `canceled`: the run was canceled.

The last three values are the terminal states.

Polling shows only status and token counts. A closer view becomes available once the dream is `running`, because its `session_id` field then identifies the session that executes the pipeline. Streaming the events of that session reveals, in real time, what the dream reads and what it writes. When the dream reaches a terminal state, this session is archived instead of deleted, so its transcript can still be read later.

At `completed`, the `memory_store` entry in `outputs` refers to a fully populated store. It is an ordinary memory store in the workspace, open to review through the Memory Stores API or the Claude Console. A developer who likes the result attaches it to future sessions as a `memory_store` resource, either replacing the input store or next to it. An unwanted result can be deleted or archived.